**When a response gets flagged and another model takes over, does it redo the tool calls?**

*My worry is a command running twice because the second model has no idea what the first one had kicked off.*

Claude Code 2.1.359 (January 5, 2027) reduced that risk. It improved fallback after a flagged response, the case where a fallback model takes over. With the change, the fallback model is told which tool calls had already started. The stated effect was that it is less likely to repeat them. That wording is a lower likelihood and not a guarantee, so a repeated call remains possible even on 2.1.359.